**A proxy stops seeing the key in requests from the command line**

Say your shell scripts send Claude API traffic to a proxy, with the address set in `ANTHROPIC_BASE_URL` or passed as `--base-url`, and the proxy looks for `X-Api-Key`. After upgrading the `ant` CLI to 2.0.0 (API version `2026-10-21`), rerun a command with `--debug`. The log line that used to read `X-Api-Key: <REDACTED>` now reads `Authorization: Bearer <REDACTED>`, whether the key was piped to `--api-key-stdin` or came from `ANTHROPIC_API_KEY`. Update the proxy so that it takes the key from `Authorization`.